**Q: I'm new to Claude Tag admin. I searched for our private #leadership channel so I could add a bundle, and it isn't under "Channels Claude isn't in". Is something broken?**

Nothing is broken. The **Channels Claude isn't in** list on the **Channels** tab shows only public Slack channels that don't have a page yet, so a private channel never appears there. For a private channel, the first step happens in Slack: add Claude to the channel. Its page then appears on the **Channels** tab, where you can open it and attach a bundle with **Add > Bundle** under **Claude's access**. Creating a page ahead of time with **Add Claude here** is the route for public channels.